By default, a Smart Report is rendered without identifying any member. Access that goes beyond this default shows up in the Compliance API feed (GET `/v1/compliance/activities`). Viewing or downloading the report with usage findings tied to identified individuals is recorded, and so is inspecting one of its listed sessions from that attributed version. Showing an organization admin the members suggested by a recommendation counts as well. All three produce the same activity type, `claude_insights_report_attribution_viewed`.